**Writing a support runbook for Claude Managed Agents over raw HTTP. What should the "next step" column say for `requires_action`?**

It should say that the client owes the session a reply. `requires_action` means the agent has not finished and the session is waiting on you. Which reply you send depends on what is outstanding:

- A tool call is paused for approval. Send a `user.tool_confirmation` event with the paused event's `id` as `tool_use_id` and a `result` of `allow` or `deny`. Deny if nobody is watching the run.
- The agent called a custom tool, one that your own code runs, and the call is allowed. Run it and send the output as a `user.custom_tool_result` event.

Both replies go in the `events` array of `POST /v1/sessions/$SESSION_ID/events`, with the beta header `anthropic-beta: managed-agents-2026-04-01`.